# Case study: the half-finished cleanup script

A maintenance agent on a self-hosted Claude Managed Agents server was running a script that deleted build directories when an administrator, Ilse, paused it. Two sessions were involved, and she treated them differently before unpausing.

**The session that ran the script.** Its history showed the call as interrupted. Ilse knew that an interrupted call can run again after the next message, in a sandbox with the same `/workspace`, so the deletion could start over. Archiving the session prevents that repeat. It is also irreversible, and an archived session can lose `/workspace` at the stack's next check, which may come at once. She therefore followed all the steps to stop the sandbox, copied the files, and archived last. The agent's creator had offered to archive it, but the server used the built-in roles, under which only an administrator can archive a session during an administrator's pause.

**The session she wanted to keep.** Ilse had changed the agent's tools, and existing sessions keep the tools they started with. While the agent was still `paused`, she updated this session's tools; the alternative would have been archiving it as well. The session was past its idle limit, which meant it could lose `/workspace` soon after the unpause, so she reset its idle time just before unpausing by sending an update session request with no changes.

**The last check.** One container she distrusted was still up. A sandbox that keeps running can regain Git and gateway access when the agent is unpaused, so she stopped it before sending the unpause request.